**A set of tools to search through**

Semantic tool search for Claude needs a collection of tools before anything can be searched. The Claude Cookbook's Python recipe "Tool search with embeddings", published on November 24, 2025, supplies eight of them, covering Weather and Finance, and keeps the set small purely for demonstration clarity. Each tool is a dictionary carrying a `name`, a `description` and an `input_schema` whose type is `"object"`, with `properties` and a `required` list inside. All eight sit in one list called `TOOL_LIBRARY`, which the recipe counts with this line:

```python
print(f"✓ Defined {len(TOOL_LIBRARY)} tools in the library")
```

The printed result is `✓ Defined 8 tools in the library`.